**I've always stored just the reply text as the assistant turn. Now that I've enabled compaction on the Claude API, can my TypeScript history code stay the same?**

It needs one change. Compaction is the beta feature (Fable / Mythos 5/5.1/5.2, Opus 4.6+, Sonnet 4.6+) that summarizes earlier context server-side when input tokens reach the trigger, 150K by default. The API returns a `compaction` block in the response, and that block must be sent back on subsequent requests. Saving only the text throws it away.

Append the complete content array from `client.beta.messages.create` as the assistant turn:

```typescript
messages.push({ role: "assistant", content: response.content });
```

You can still pull out the text for display, but the `messages` history should hold all of `response.content`.